**Why Claude Desktop won't send `.env` to SharePoint by path**

Asked to save `.env` to OneDrive or SharePoint by its path, Claude gets a refusal from Claude Desktop, because the name identifies a credential file. Files covered by a `Read` deny rule are refused too. This safeguard has a limit: it guards only the route in which Claude names a path, so content Claude has read can still be written directly into the call. The path route belongs to the local Microsoft 365 connector's `sharepoint_upload_file` and `sharepoint_update_file` tools in Claude Desktop 19.9903.0 or later.